Nadia's Model Context Protocol (MCP) server calls a slow shipping API. Her requests have no time limit, and she types the API's replies loosely before passing them along as structured results.

The quality checklist in the mcp-builder skill's Node/TypeScript SDK v2 guide, in anthropics/skills, sets expectations for this code. Upstream requests, meaning the calls the server makes to outside services, should pass `ctx.mcpReq.signal` and have a timeout. In v2, `ctx.mcpReq.signal` is the handler-context replacement for v1's `extra.signal`.

On typing, the checklist calls for strict TypeScript with no `any`. It also says upstream data should be validated where it feeds `structuredContent`, the structured data field of a tool result. Nadia's fix list has four entries: forward the signal, add a timeout, remove `any` under strict settings, and validate the shipping data before it goes into `structuredContent`.